**What does a PreToolUse hook look like in TypeScript, and how do I deny a call?**

Experienced dev, new to the Claude Agent SDK. I need the config shape and the return values for allow versus block.

**Answer:** A `PreToolUse` hook intercepts a tool call before it executes. Under `hooks`, `PreToolUse` is an array of entries, each with a `matcher` naming the tools and a `hooks` array of async functions:

```typescript
hooks: {
  PreToolUse: [
    {
      matcher: "Write|Edit|MultiEdit",
      hooks: [
        async (input: any): Promise<HookJSONOutput> => {
          // Validation logic goes here
          return { continue: true };
        }
      ]
    }
  ]
}
```

Returning `{ continue: true }` lets the call go ahead. To refuse it, return `{ decision: 'block', stopReason: '...', continue: false }`, with your own text in `stopReason`.